**From a case file to a full workspace**

Working a consulting case takes organized numbers to analyze and a sense of direction about which analyses to run. Claude supplies both after a learner uploads the case. The numbers arrive as a spreadsheet model, with extracted data and analytical frameworks in place. The direction arrives as structured guidance covering what should be analyzed and how the recommendation can be approached. Together these two pieces form the complete practice environment that Claude creates for case interview practice.